**I only changed one Python script in my Claude custom skill. For the new version, I point the upload at that single file, right?**

Point it at the skill's directory. The Anthropic Python SDK has a helper called `files_from_dir`, which accepts the path of a skill directory and produces the value for the `files` parameter of `client.skills.versions.create`. You import it from `anthropic.lib`.

The Claude Cookbook notebook on building custom skills shows the same situation. Only `interpret_ratios.py` is edited, yet the path handed to `files_from_dir` is the whole `analyzing-financial-statements` folder:

```python
from anthropic.lib import files_from_dir

skill_path = str(SKILLS_DIR / "analyzing-financial-statements")
version = client.skills.versions.create(
    skill_id=skill_id,
    files=files_from_dir(skill_path),
)
```

In this code, `client` is an `Anthropic` client and `SKILLS_DIR` is the folder that contains your custom skills.